**Saw `context.tool_use.id if context.tool_use else "-"` in a timing wrapper for a Claude browser driver. Why the conditional, and what does the rest look like?**

The conditional guards against a missing `tool_use`: the log line gets `-` in place of a call ID. The wrapper is an `execute` override for the browser toolset in Anthropic's Python SDK (beta). It notes `time.monotonic()`, runs the parent's `execute`, logs the member `name` with the elapsed time, and returns the result.

```python
import time


class TimedBrowser(MyBrowser):  # MyBrowser and log are yours
    def execute(self, context, name, input):
        started = time.monotonic()
        result = super().execute(context, name, input)
        elapsed_ms = (time.monotonic() - started) * 1000
        call_id = context.tool_use.id if context.tool_use else "-"
        log.info("%s %s %.0fms", call_id, name, elapsed_ms)
        return result
```

Because of the override, the SDK counts all members as implemented. Disable unserved ones with `configs` first.